**Q: I remember `#f59e0b` being the suggested sidebar color for warnings in Zoom Team Chat cards. Is that right, and what are the others?**

You remember correctly. The message card reference in the partner-built Zoom plugin lists four common values for `sidebar_color`, the hex field that colors the sidebar of a `section` component:

| Meaning | Hex value | Color |
|---|---|---|
| Success | `#10b981` | green |
| Error | `#ef4444` | red |
| Warning | `#f59e0b` | orange |
| Info | `#3b82f6` | blue |

An error block, for example, uses the red value:

```javascript
{
  "type": "section",
  "sidebar_color": "#ef4444",
  "sections": [
    { "type": "message", "text": "Database connection failed" }
  ]
}
```

The reference presents these as common colors, and its best practices advise against random colors that carry no meaning.